**Q: Compaction just fired on the Claude API. Do I need to go delete all the old messages myself now?**

No, the API drops them. With the `compact_20260112` context edit (beta `compact-2026-01-12`), compaction summarizes the earlier conversation and returns the summary as a `compaction` content block. Your client serializes that block back into the conversation. In Python, with `block` as the returned compaction block:

```python
{"type": "compaction", "content": block.content}
```

On the next request, the Claude API drops everything before that block, and the agent continues from the summary. If your agent loop rebuilds messages by block type, give it a case for `compaction` so the block is sent back. A hand-built compactor differs here, since it replaces the old message list itself.